**I searched for a beta flag for Claude's cache diagnostics and found nothing. Did it get pulled?**

There is no flag to find. Cache diagnostics is generally available on the first-party Claude API, and your application opts in by including the `diagnostics` object in the request, without any beta header.

Outside the first-party API, coverage is thin. Amazon Bedrock and Google Cloud Vertex AI don't support cache diagnostics. Claude Platform on AWS and Microsoft Foundry are unconfirmed: the feature's docs page lists neither of them, which means support hasn't been verified either way. If you deploy on one of those two, send a test request with the `diagnostics` object and look at the result before you build anything that depends on it.